`TemplateVersion`, with the value `"2"`, is one of eleven outputs of the CloudFormation template for a customer-held Amazon S3 bucket in Claude Platform's Enterprise Frontier Safeguards (EFS). It reports the version of the file. `BucketName` identifies the bucket, `BucketRegion` gives the region of the bucket and key, and `KeyArn` is the KMS key that encrypts the bucket. The remaining seven are role ARNs: `IngestRoleArn`, `ReadRoleArn`, `MaintenanceRoleArn`, `MediaErasureRoleArn`, `VerifyRoleArn`, `TranscriptsRoleArn` and `ReviewRoleArn`.

```yaml
TemplateVersion:
  Description: The version of this file.
  Value: "2"
```